Tunde is teaching himself web design and wants his portfolio to gain more breathing room as the screen gets wider. He doesn't know at which widths to change things.

Anthropic's article "Build responsive web layouts" (October 10, 2025) describes the typical hand-written approach. Developers start with base styles, then add breakpoints, the widths where styles change, at common device sizes: 768px for tablets, 1024px for desktop and maybe 1440px for large screens. A CSS media query at each breakpoint overrides properties to adjust layout, typography and spacing:

```css
.container {
  width: 100%;
  padding: 1rem;
}

@media (min-width: 768px) {
  .container {
    padding: 2rem;
  }
}

@media (min-width: 1024px) {
  .container {
    max-width: 1200px;
    margin: 0 auto;
  }
}
```

Here the padding doubles from 768px upward, and from 1024px the container is capped at 1200px with automatic side margins.